**Submodules and refused session deletes (Claude Code v2.1.274)**

A refused delete in Claude Code's agent view (research preview) can occur when git or your `WorktreeRemove` hook couldn't remove the session's worktree. Claude Code may then offer to delete again and remove the directory anyway. In v2.1.274, a checked-out submodule stopped blocking that offer once Claude Code verified it had no uncommitted changes to tracked files. Uncommitted work inside a checked-out submodule counted as uncommitted changes, and the message named the submodule. Before this release, any submodule checkout blocked the offer, with a message saying the worktree contains a nested repository.